**Q: How much prompt and response text fits in one span with Full content on the Claude API?**

By default, up to 0.75 MB of content per span. This limit applies in Full content, the OpenTelemetry mode in which spans from the Claude API and the Anthropic SDK carry model prompts and responses. The figure is large enough for a 200k-token context window of English text. It is also small enough to stay under the 1 MB request limit that many observability platforms and proxies enforce. One case differs from the default: when you select a partner platform as the **Provider** in the Console, the Console sets a limit that this platform accepts.